Compliance API activation follows from accepting the terms for Enterprise Frontier Safeguards (EFS, in beta) on Claude Models on Google Cloud (Anthropic managed). The API starts recording activity for your organization and for any other eligible organization linked to your Verification Portal profile, and organizations linked later can get it too. You can't turn it off yourself in a Claude Console organization that has EFS. It doesn't spread to that organization's parent or to other organizations under the parent.